Rubrics for Claude Managed Agents outcomes (beta) can be derived from an example when none exists yet. The rubric is the required markdown list of criteria that a grader applies to the agent's artifact. To produce one, give Claude a known-good artifact, ask it to analyze what makes that content good, and convert the analysis into criteria. Results from this approach are often better than those from criteria written with no example to start from.